# When, how, and with what address: claims about the authentication

Some claims in an ID token from signing in with Claude (a Beta Service) describe the person, and others describe the act of signing in.

*When* is answered by `auth_time`, the time the person last authenticated to Claude. *How* is answered by `amr`, an array holding one value: `otp` for an emailed sign-in link, sign-in code, or organization invite link, and `fed` for Google, Apple, Microsoft, or single sign-on. Any other method leaves `amr` out. *For which request* is answered by `nonce`, which repeats the value from the authorization request and is absent if none was sent. *From whom and for whom* are `iss`, always `https://identity.anthropic.com/users`, and `aud`, the app's client ID.

The personal claims depend on the scopes in the authorization request. The `email` scope brings `email`, the address on the Claude account, and is also required for `email_verified`. The `profile` scope brings `name`, the account's full name, provided that the account has one.

`amr` and `email_verified` are related but can't stand in for each other. A sign-in's ID token has `email_verified` set to `true` in these cases:

1. The person used Google, and Google reports the address as verified.
2. The person used their organization's single sign-on, and the address belongs to one of the organization's verified domains.
3. The person signed in with a link or code that Anthropic emailed to the address.

The value `fed` covers more providers than that list names and says nothing about its conditions, so an app reads `email_verified` directly. That claim has two states, `true` and absent. It is never `false`, and at sign-in its absence means that the address is unverified.